**Q: I assume `/write-spec` takes my one-line idea and immediately prints a finished PRD. Is that how it works?**

No, generating the document is only the fourth of five steps. The write-spec skill in Anthropic's product-management plugin (repository anthropics/knowledge-work-plugins) sets out this workflow for Claude:

1. Understand the feature.
2. Gather context.
3. Pull context from connected tools.
4. Generate the PRD.
5. Review and iterate.

Before the product requirements document (PRD) is written, the skill has Claude establish what you want to spec, ask you for background, and draw on any tools that are connected. After the draft exists, a review step follows in which sections can be adjusted or expanded.